The Usage and Cost API is the legacy way to get an organization's usage and cost data on Claude Platform, with its usage endpoint at `/v1/organizations/usage_report/messages`. The Usage and Cost Analytics API, in beta, tracks this data through `/v1/organizations/analytics/usage` and `/v1/organizations/analytics/cost`. Cloud support differs. Claude Models on Google Cloud (Anthropic managed) offers the legacy usage endpoint and both analytics endpoints, while Claude Platform on AWS offers the analytics pair without the legacy endpoint.